Claude Managed Agents (beta) is listed as not eligible for HIPAA, and the status extends to all of its sub-features. Vaults are one of those sub-features: they hold the credentials that an end user has for third-party services and let sessions reference them by ID. Vaults therefore share the same status, and no part of Managed Agents is an exception to it.